Skipping `/invite @Claude` before asking for a Claude Tag pairing code is easy to recover from. Slack responds to the admin's `@Claude connect` message by saying Claude isn't in that channel, and the command has to be repeated once Claude is there. The notice carries a button labeled **Add Them**; clicking it and resending the command gets the code that pairs the Slack workspace with a Team or Enterprise Claude organization.